**Tool reference: Phoenix by HG Insights**

The Claude marketplace on claude.com carries a plugin called Phoenix by HG Insights, which is presented there as "AI-powered B2B data intelligence & analytics" (B2B is short for business-to-business). The plugin provides 15 tools, and their names fall into three groups.

*Company tools (12).* Every tool in the largest group carries the prefix `company_`:

```
company_technographic
company_firmographic
company_search
company_intent
company_spend
company_cloud_spend
company_contracts
company_fai
company_operating_signals
company_install_time_series
company_gov_opportunities
company_gov_relationships
```

*Contact tools (2).* Two tools begin with `contact_`:

```
contact_search
contact_enrich
```

*Web tool (1).* The remaining tool belongs to neither of those families:

```
web_search
```

Twelve company tools, two contact tools and one web tool add up to the total of 15. A few naming patterns make the list easier to remember. Three tools end in `_search`, one in each group: `company_search`, `contact_search` and `web_search`. Two tools end in `_spend`, namely `company_spend` and `company_cloud_spend`. Two others share the longer prefix `company_gov_`, and these are `company_gov_opportunities` and `company_gov_relationships`. The first two names in the company group contain the terms "technographic," which refers to the technologies a company uses, and "firmographic," which refers to a company's profile as an organization.